**Q: What dependency does my Xcode project need to reach Claude with App Attest, and will it run on whatever OS version my users have today?**

Add Claude for Foundation Models, the Swift package at github.com/anthropics/ClaudeForFoundationModels. It is how iOS and macOS apps use App Attest with the Claude API. To configure it, create an app integration in the Claude Console, copy the client ID that starts with `clid_`, and pass it in:

```swift
.appAttest(clientID: "clid_...")
```

Don't count on older OS versions. The package is in beta and requires the OS 27 betas. Its APIs might also change while the beta lasts, so code you write against it now may need adjusting.